**Polling that never notices a Bundle attachment**

A poller that rereads Slack channels only when their last-changed time advances can overlook a Claude Tag Bundle being attached or detached. The dependable check starts from the other side: look at where the Bundle is attached. In the beta Claude Tag API, available only to Claude Enterprise organizations, attaching or detaching a Bundle isn't enough on its own to move the channel field `updated_at`.